Marta writes firmware and keeps a Mac in the office next to a test board on the same network. From home she works on that Mac through an SSH session in Claude Desktop. A script that contacts the board ends with `No route to host`. She logs in to the Mac with `ssh` in a terminal, runs the identical script, and it succeeds.

The mismatch matches a known case for macOS remote machines: macOS can block a Desktop SSH session from the Mac's local network, so a command connecting to another device there fails even though it works over `ssh` in a terminal. An administrator of that Mac can add the network to the Mac's allowed local networks, followed by a restart. That setting needs macOS 15.5 or later and opens the network to every program on the Mac.